**`Usage` and `NonNullableUsage` in the TypeScript Agent SDK**

Token usage statistics in the TypeScript Agent SDK are described by `Usage`, which is the `BetaUsage` type from `@anthropic-ai/sdk`. Only two of its fields are guaranteed to be numbers: `input_tokens` and `output_tokens`. Every other field may be `null`:

- `cache_creation_input_tokens` and `cache_read_input_tokens`
- `cache_creation`, an object holding `ephemeral_5m_input_tokens` and `ephemeral_1h_input_tokens`
- `server_tool_use`
- `service_tier` and `speed`
- `inference_geo`
- `iterations`
- `output_tokens_details`
- `fallback_credit`

Two of these take a fixed set of strings. When not `null`, `service_tier` is `"standard"`, `"priority"` or `"batch"`, and `speed` is `"standard"` or `"fast"`. The string `"standard"` appears in both sets, so a log line that prints it should say which field it came from.

One known `null` case involves `output_tokens_details`, the breakdown of billed output that requires TypeScript SDK v0.3.228 or later. Assistant messages that Claude Code synthesizes, such as API-error messages, carry `null` in that field.

`NonNullableUsage` is a mapped type that strips `null` from every field except one:

```typescript
type NonNullableUsage = {
  [K in keyof Usage]: K extends "fallback_credit"
    ? Usage[K]
    : NonNullable<Usage[K]>;
};
```

The conditional leaves `fallback_credit` untouched, so code holding a `NonNullableUsage` value still checks that field for `null`. The field may also not exist on the type at all. `@anthropic-ai/sdk` added `fallback_credit` in 0.115.0, and whether `Usage` carries it depends on the version of that package that is installed.